During a service migration at an agricultural equipment maker, a developer deleted an obsolete credential from Claude's company-wide Slack configuration with no error. Adding the replacement credential a minute later failed with a `400`, and so did an edit to the instructions.

The configuration is a Claude Tag Bundle attached to the company's Enterprise Grid as a whole. The Claude Tag API (beta, Claude Enterprise only) can change Bundles attached to channels, group direct messages, workspaces or Slack defaults, or applied by a channel rule that matches channel names. Most other attachments are unsupported, including one to a whole Enterprise Grid or to a project.

For such a Bundle, deleting credentials is the single permitted change. Any other change to its contents returns `400` with `bundle_attachment_not_supported`. The new credential has to be added in claude.ai by someone able to edit the Bundle, such as a Claude Tag admin.